**The `call` class method of a Ruby MCP tool**

`call` is where a tool built with the Ruby SDK for the Model Context Protocol (MCP), the `mcp` gem at 1.6.0 or higher, implements its logic. It is a class method, defined inside `class << self` in a subclass of `MCP::Tool`. The properties of the tool's input schema arrive as keyword arguments, followed by `server_context: nil`. A tool whose schema has one property named `state` is written like this:

```ruby
class GetAlerts < MCP::Tool
  class << self
    def call(state:, server_context: nil)
      state_code = state.upcase
      # ...
    end
  end
end
```